Exporting a configuration file from the app isn't the only way to point Claude Desktop on 3P (19.9903.0 or later) at a Claude Platform on AWS workspace. An admin can sign in on claude.ai, switch to the deployment's organization, and enter the provider, the **Workspace region**, the **Workspace ID** and the credential fields there, finishing with **Save changes**. The **Inference provider** value is **Claude Platform on AWS**. This connection doesn't serve Claude Code outside Claude Desktop or the Claude for Microsoft 365 add-in. The page is **Organization settings > Desktop 3P > Connection**, part of the Enterprise Admin Console.